**Editing pass: tightening four sentences in an internal Claude API wiki**

A platform team summarized Anthropic's feature eligibility tables, which rate features for legacy zero data retention (Legacy ZDR), Enterprise Frontier Safeguards ZDR (EFS ZDR, in beta), and HIPAA readiness. Four of its sentences needed repair.

*Draft:* "Qualified features store some conversation content."
*Revision:* "Features marked 'Yes (qualified)' store neither our prompts nor Claude's outputs. They briefly retain a bounded technical artifact that the feature needs, and the Details column says which."

*Draft:* "Under EFS ZDR, nothing is stored anywhere, on any endpoint."
*Revision:* "Under EFS ZDR, 'not stored' describes Anthropic. Sealed Safety Data is written to our own storage. The ratings cover `api.anthropic.com` only, and the arrangement applies once our setup takes effect."

*Draft:* "The platform features table rates features for both the Messages API and Claude Managed Agents."
*Revision:* "The table lists features related to both, some offered in just one, but each rating is for the Messages API. No feature in Claude Managed Agents is eligible for Legacy ZDR or HIPAA readiness, apart from self-hosted Managed Agents under Legacy ZDR."

*Draft:* "Features marked 'No' for HIPAA get rejected, so they can't be misused."
*Revision:* "'No' means not eligible. An organization with HIPAA readiness enabled must not send protected health information (PHI) through such a feature. Unless the Details column says otherwise, the API shouldn't be relied on to block it with a `400` error."

The browser use tool supports the last edit. It is marked "No" for HIPAA, and its Details entry states that requests including it are not blocked.